`deny-refund-request.md` is a worked reference example for the ticket-deflector skill in Anthropic's Small Business plugin, kept in the GitHub repository anthropics/knowledge-work-plugins at `small-business/skills/ticket-deflector/reference/examples/`. It follows a made-up customer, Deb Whitaker, who wants her money back on a stand mixer bought fourteen months earlier, although the written policy allows returns for only 60 days. The example shows how to decline the refund, offer another remedy in its place and still keep the customer.